**Content and the records around it: a lesson on CMEK boundaries in Claude Enterprise**

A customer-managed encryption key (CMEK) on Claude Enterprise covers a great deal of working content, while several records that sit beside that content are encrypted with Anthropic's key. Three areas show the pattern.

Consider skills. Chat content, with its skills and plugins, is under the customer's key. Once an owner turns on skills from connectors, however, two records appear outside it. Anthropic caches each connector's skill list, which holds every skill's frontmatter (its name and description, for example) along with the paths, sizes and hashes of its files. Anthropic also saves a user's **Always allow** selection, together with the connector's ID and the skill's name and version.

Plugins differ, because their descriptive details are covered. A plugin version in the Plugins API has its display name, description, version number, release notes, files and component list, such as skills and commands, encrypted with the customer's key. Covered does not mean inspected: skill and plugin security scanning can't be turned on under CMEK, so installs happen without a scan.

Next come account-level items. Cowork in Claude Desktop uses the customer's key, but Cowork **Global instructions** and the **Instructions for Claude** section of Personal preferences use Anthropic's. Both are set per account and follow the user across every organization they belong to. Names, email addresses, profile pictures and device names of users are under Anthropic's key too.

Two further items complete the picture. Anthropic can preserve specific records in three narrow cases. Some searches also put the typed terms in the request URL, where logs outside the customer's key might record them.